# Postmortem: an effort change that changed nothing in a Claude fan-out

**Setting.** A team adapted Anthropic's Python SDK orchestration mode example for the Claude API, in which a main agent splits a task into subtasks and runs each as a parallel subagent on `claude-opus-5-6`.

**What happened.** After one complete run, an engineer changed the `EFFORT` constant to `"xhigh"` and reran the job. The subtask prompts came out word for word the same, and the old findings came back, with `[journal] cache hit for` lines on stderr.

**What worked as designed.** Effort does reach subagents. Every subagent request is streamed with `max_tokens=64000` and the main loop's own effort level:

```python
with client.messages.stream(
    model=model,
    max_tokens=64000,
    system=subagent_system,
    output_config={"effort": EFFORT},
    tools=[BASH_TOOL, REPORT_TOOL],
    messages=messages,
    timeout=REQUEST_TIMEOUT_SECONDS,
) as stream:
    response = stream.get_final_message()
```

**Cause.** Those requests were never sent. Because starting dozens of subagents over is costly, the example consults a journal before dispatching one. The journal is a local JSON file that pairs the SHA-256 hash of a prompt with the result recorded for it. Only the prompt text feeds the hash:

```python
key = hashlib.sha256(prompt.encode()).hexdigest()
```

Neither the model name nor the effort level affects `key`, so identical prompts matched the earlier entries. Rewording a prompt even slightly would have produced a miss.

**Why it persisted.** A recorded result is served on every later run until the journal file is removed. That behavior lets an interrupted run recompute just its unfinished subtasks. The deduplication applies between runs and not among prompts within one fan-out wave.

**Action.** Delete the journal file after changing `MODEL` or `EFFORT` when fresh results are wanted.